**Comparison: removing things in the Claude Files API, Skills API and Managed Agents memory history**

"Remove it" maps to a different request depending on the object, and one of the cases is not a `DELETE` at all.

| Object | Request | Operation |
| --- | --- | --- |
| File | `DELETE /v1/files/{file_id}` | DeleteFile |
| Skill | `DELETE /v1/skills/{skill_id}` | DeleteSkill |
| One skill version | `DELETE /v1/skills/{skill_id}/versions/{version}` | DeleteVersion |
| Text of a memory version | `POST /v1/memory_stores/{memory_store_id}/memory_versions/{version_id}/redact` | RedactMemoryVersion |

For a file, the deletion path is the one that GetFile reads. Checking the file first with the SDK's `retrieve_metadata` method and then deleting it means two requests to the same URL with different methods.

Skills offer a choice of target. A path that ends at the skill ID deletes the skill, and a path that continues to a version deletes that version.

Memory history works differently. A Managed Agents memory store records each mutation as an immutable snapshot with a `memver_` ID, and deleting a memory is itself such a mutation: `deleted` is one of the `operation` values, next to `created` and `modified`. To take text out of a past snapshot, redact it. That wipes `path`, `content`, `content_size_bytes` and `content_sha256`, so the snapshot stops revealing where the memory lived, what it said, how large it was and what its hash was. The actor and timestamps stay.

Redaction is a beta memory store call and needs `anthropic-beta: agent-memory-2026-07-22`. The file and skill deletions need no beta header.